`MAX_TOOL_TURNS` caps the tool-use loop in the Kotlin client of the Model Context Protocol (MCP) "Build an MCP client" tutorial. Each turn of the loop executes the tools that Claude requested through `tool_use` blocks and returns the results. The loop ends early when a response holds no `tool_use` blocks, and otherwise ends once the cap is reached. The constant should stay in the code, because it makes a run that keeps requesting tools stop with a visible message. In `processQuery` the loop is written as `repeat(MAX_TOOL_TURNS) { ... }`, and the message is added after it:

```kotlin
if (wantsTools) finalText.add("[Stopped after $MAX_TOOL_TURNS tool-use turns]")
```